An insurance company's technology director has won approval to bring in autonomous software and assumes the hard part is over. A colleague asks him what he expects to be difficult next, and he has no ready answer.

Anthropic's article "Building AI agents for financial services" places the difficulty after the decision to adopt. It argues that for most organizations the real challenge isn't adopting AI agents, which are autonomous systems that handle long tasks with minimal intervention. The challenge is building systems that navigate complex regulations, manage real-time risk and protect customer assets while improving business outcomes. By that argument, the director's plan should be judged on those three demands together with the business result, because the article treats them as things a system has to achieve at the same time.